WiX Stores Sales & CRO - Automations.app is a Claude marketplace plugin whose listing names three tasks beyond auditing a store URL. It can draft abandoned-cart and post-purchase flows for Wix Automations. It can measure popup lift. It can also plan cross-sells involving Wix Bookings. The listing's verbs differ by task: the flows are drafted, the lift is measured, and the cross-sells are planned.